**Q: Okay, this part confuses me. The agent runs on Anthropic's side, my database code runs on mine. How does the agent actually get query results without connecting to the database?**

It asks your application through a custom tool. In Claude Managed Agents, the host-side custom tool pattern ("host-side" meaning inside your own process) works as a round trip:

1. Your application defines a custom tool on the agent.
2. When the agent calls that tool, the session pauses with `requires_action`.
3. Your process runs the query, for example with pymongo against MongoDB Atlas.
4. You post the output back as a `user.custom_tool_result` event.

In Python, you watch for the pause and send the result through the Anthropic SDK's beta namespace `client.beta.sessions.events`. Because your process handles each call, the database secret stays with you.